Some input fits poorly into the arguments passed to a Claude Code slash command. A user may have to weigh complex options against their trade-offs, pick several items from a list, make a decision that needs explaining first, or supply preferences and configuration interactively. For these situations, Anthropic's plugin-dev command-development skill says the command should put its questions to the user while it executes, by means of the AskUserQuestion tool, instead of depending on arguments.